**Trusting the author is not the whole question**

Rachel's former colleague wrote a small log-search helper for AI assistants. She has known him for years and has read his code, so she installs it on her operations workstation without further thought.

The helper is a local Model Context Protocol (MCP) server, and her colleague's code is only part of what arrives. A local server brings its full dependency tree, fetched at install time. Even with an honest author, the server can be dangerous if one package in that tree was compromised in a supply chain attack.

The server runs as an ordinary process under Rachel's account, with her environment variables, her files and unrestricted outbound network access. Since she cannot settle the risk by vouching for the author, she should treat the server as untrusted code and run it at reduced privilege in a container, sandbox or virtual machine (VM).